One tunnel can front both an MCP server and the OAuth authorization server that goes with it. In a Claude Platform MCP tunnel (research preview), each of the two gets a separate entry in the proxy config, and the edit is followed by a restart, either `helm upgrade` or `docker compose restart mcp-proxy`. The entries go under `routes`:

```yaml
routes:
  mcp: http://your-mcp-server:8080
  auth: http://your-auth-server:8080
```